How does a team know that its search for a cheaper Claude model and effort setting is finished? It checks whether any untested combination is still projected to cost less than the incumbent, the best passing combination so far, whose cost is written c*. It also checks whether the extension trigger is calling for a low-effort probe of the frontier tier above the grid. If nothing projects cheaper and no such probe is due, the incumbent is the result. That pair of checks is the stop rule of the model × effort walk.